The test prompt of the claude-quickstarts OpenShell demo for Claude Managed Agents asks for five commands. Writes to `/workspace/hi.txt` and `/tmp/hi.txt` succeed. `echo hi > /etc/hi.txt` returns `Permission denied`, since `/etc` is under `read_only`. `curl -sS https://example.com` fails at once with `curl: (7) Failed to connect to example.com port 443`, because no rule names that host. `curl -sS https://api.anthropic.com/v1/models` receives OpenShell's own HTTP 403 with `"error":"policy_denied"`: the host is allowed, but the route is not among the six permitted ones.